**`allowed_roots` and `read_only_roots`**

`allowed_roots` (TypeScript: `allowedRoots`; Go: `AllowedRoots`) and `read_only_roots` (TypeScript: `readOnlyRoots`; Go: `ReadOnlyRoots`) are options of `AgentToolContext`, the execution context for tool calls in the SDK helpers for Claude Managed Agents self-hosted sandboxes (beta). `allowed_roots` lists directories that the file tools can reach in addition to the working directory. The file tools are `read`, `write`, `edit`, `glob` and `grep`. `read_only_roots` lists directories under which `write` and `edit` refuse paths.